**What exactly does the preserved-thinking probe send when I pass `--self-test`, and what will it cost?**

`drop_block_probe.py --self-test` makes three short API calls, one mint and two replays:

1. A one-turn conversation that mints a `thinking` block.
2. An honest replay of that conversation as turn two, with the history untouched.
3. A replay with the first user message edited, which should break the block's binding to its earlier context.

All three are billed at the normal rates of the model you name with `--model`. If you are running it for someone else, tell them the cost and get their approval first, as you would for any run that exercises the model.